A product designer is sketching an AI colleague for a project management tool, one that picks up tasks next to human team members. She wants to know whether anyone has built this and what they built it with.

Asana has, according to Anthropic. It built AI Teammates, which are collaborative AI agents that work alongside humans inside Asana projects, taking on tasks and drafting deliverables. Anthropic says the Asana team used Claude Managed Agents, its suite of APIs for cloud-hosted agents, to add advanced features dramatically faster than they would have been able to otherwise. The account appears among the customer examples in Anthropic's announcement of Managed Agents, dated April 8, 2026.